An agent that closes stale tickets every night changes another system's records and hands back nothing for a grader to examine. Claude Managed Agents (beta) has a starting event for deliverables, `user.define_outcome`, but this job has no artifact to score. Conversational runs and runs without checkable output are handled the same way. For all of them, the scheduled deployment's `initial_events` should begin with a `user.message`, as in this Python SDK argument:

```python
initial_events=[
    {"type": "user.message", "content": [{"type": "text", "text": "Close the stale tickets."}]},
]
```